A travel creator gets plenty of views on his short videos but earns little from them. He would like viewers to become buyers of his city guides, and he would like something concrete to show companies that might pay him.

The Saypage plugin in the Claude marketplace describes a tool for each goal. According to its listing, Saypage helps turn an Instagram Reel's views into customers with three things: a page, a keyword DM (a direct message sent to followers who comment a chosen word) and a review of each step. For the second goal, the listing says it helps users get paid by brands with a media kit page built from their real numbers. The creator could set up a guide page with a keyword DM for viewers, review each step, and build a media kit page for brands.